# How the stream idle timeout works in Claude Desktop on 3P

A gateway can hold a streaming response open without delivering model output. During that time it may send keep-alive pings, which are either SSE `ping` events or `:` comment lines. Claude Desktop on 3P lets an administrator decide how much longer to wait in that state through the managed-configuration key `inferenceStreamIdleTimeoutSec`, shown in the app as **Stream idle timeout**. The key exists since version 1.44121.1 and works with the Gateway provider only. It takes an integer number of seconds between 300 and 1,800, and the default is 300.

The value means different things depending on what the connection is doing:

| State of the response | What Claude Desktop does |
| - | - |
| Pings are arriving, but no model output | Waits at least about five minutes, then the configured seconds on top |
| Silence, with no pings | Fails the attempt a minute or so after the configured seconds |
| No response headers at all | Fails the attempt after 15 minutes at most |

With a value of 600 and steady pings, a session therefore waits roughly five minutes or longer and then ten minutes more.

The Code tab has its own ceiling. Sixteen minutes of silence ends a session there, so raising the key past 900 changes nothing for that tab.

Claude Code has a related setting, `CLAUDE_STREAM_IDLE_TIMEOUT_MS`, which can appear in its managed settings. For sessions that the desktop app starts, `inferenceStreamIdleTimeoutSec` wins over that setting for as long as the key is set.